One code execution is the unit within which programmatic tool calling saves latency. Between the tool calls that Claude's script makes inside that execution, the model is not re-sampled. For that reason, batch similar operations into a single code execution when possible. Strictly sequential workflows, in which Claude has to reason over each result before the next call, can't skip the round trip. On the Claude API the feature requires code execution tool version `code_execution_20260120` or later and a supported model.